**Missing runs during a burst of GitHub activity**

During a cleanup afternoon, an engineering manager named Lucia relabeled a long backlog of issues in under an hour. Her automated triage ran for the first batch, went quiet for the rest, and resumed later on new issues.

That pattern matches a limit on GitHub triggers for Claude Code cloud scheduled tasks (formerly routines, in research preview). GitHub webhook events are subject to hourly caps at two levels: per task and per account. Once a cap is reached, further events are dropped until the window resets.

Because one cap covers the whole account, events for her other GitHub-triggered tasks count too. Lucia can reduce the volume by choosing a specific action in an event category, such as only opened issues, instead of reacting to all actions. For pull request triggers, filters narrow which pull requests start a session.